An IT manager at a consulting firm wants a monthly number for how often Claude's actions fail in PowerPoint and Word. Her plan is to tally every `tool_execution_failed` entry in the company's log store.

The total would be too low. Those entries are diagnostic log records that the Claude for M365 add-in sends to a custom OpenTelemetry collector, and they are not a count of failures. When a tool call fails in a way the add-in expects, no `tool_execution_failed` record is sent. Examples are a change that the user declined and a tool that a policy blocked, although some policy refusals send a different record of their own. A failed tool call from a PowerPoint slide worker also sends no `tool_execution_failed` record. She can use the records to investigate the problems that were logged, but she should not report their number as the failure total.